**A teammate quoted $1.19 for Claude Fable 5.1 on a coding benchmark. Is that per attempt, and how solid is it?**

It's per solved task, not per attempt. Claude Fable 5.1 solved 92.3% of the 478 problems counted in Anthropic's SWE-bench Pro subset, for $1.19 USD per solved task. The result comes from one run at the model's default effort on August 26, 2026, so it isn't an average of several runs.

The cost is priced as a customer's organization is metered, with each request's prior prompt as a cache read and its new tokens as a 5-minute cache write. The 92.3% score applies to Anthropic's subset only and is not comparable to the public SWE-bench Pro leaderboard.